Bottlenecks that leaders may never have noticed can get automated when every employee is free to experiment. A top-down assignment carries two risks by comparison: choosing the wrong workflow, and choosing the wrong person for it. Anthropic's Boris Cherny made this case, describing it as the way innovation actually happens, while talking with DoorDash co-founder and CTO Andy Fang in the Office Hours series. Fang agreed with him.